# Worked example: three permission updates from one Claude Code approval

Suppose a `PermissionRequest` hook, the Claude Code hook that can answer a tool permission prompt for the user, approves a call and should make three changes too. It should allow the GitHub MCP tool `mcp__github__get_issue`, remove an ask rule for `Bash(npm test)`, and add a second folder as a working directory. Each change is one permission update entry in `updatedPermissions`:

```json
{
  "hookSpecificOutput": {
    "hookEventName": "PermissionRequest",
    "decision": {
      "behavior": "allow",
      "updatedPermissions": [
        {
          "type": "addRules",
          "rules": [{ "toolName": "mcp__github__get_issue" }],
          "behavior": "allow",
          "destination": "localSettings"
        },
        {
          "type": "removeRules",
          "rules": [{ "toolName": "Bash", "ruleContent": "npm test" }],
          "behavior": "ask",
          "destination": "localSettings"
        },
        {
          "type": "addDirectories",
          "directories": ["/path/to/shared-lib"],
          "destination": "session"
        }
      ]
    }
  }
}
```

The first entry adds a rule, and `addRules` accepts `"allow"`, `"deny"` or `"ask"` as its `behavior`. The rule has no `ruleContent`, because an allow rule for an MCP tool matches only when that field is omitted.

The second entry shows how a rule with a specifier is split: `Bash` goes in `toolName` and `npm test` in `ruleContent`. A whole-tool rule, written `Bash` or `Bash(*)`, would be just `{ "toolName": "Bash" }`. `removeRules` deletes matching rules of the named `behavior`. The third rule type, `replaceRules`, has the same three fields (`rules`, `behavior`, `destination`) but is broader: all rules of that `behavior` at the destination give way to the supplied list.

The last entry has different fields. `addDirectories` takes `directories`, an array of path strings, plus `destination`. Its counterpart `removeDirectories` takes the same two fields and removes working directories.